**Sorting workflow events by run**

One Claude Managed Agents (beta) session can have several workflow runs open, each executing a program that the agent wrote, so a client has to group events by run. All `workflow_run.*` events carry a `wrun_…` value for this. It is missing only when a `workflow_run.error` arrives and no run was created: JSON shows `null`, Go `""`, Java `Optional.empty()`, Ruby `nil`, and Python and Rust `None`. The field is `workflow_run_id`, spelled `WorkflowRunID` in Go and C#, `workflowRunID` in PHP, and `workflowRunId` in Java.